**Q: I'm new to Claude Managed Agents and want the agent's tools to run on my own hardware inside NVIDIA OpenShell. Is there a guided setup somewhere?**

Yes. The anthropics/claude-quickstarts repository on GitHub has a skill named `openshell-sandbox`, in the file `managed-agents/self-hosted-sandboxes/openshell/setup-skill.md`. It is a step-by-step walkthrough for setting up NVIDIA OpenShell, an open source runtime for agents, as the self-hosted sandbox for Claude Managed Agents. The walkthrough covers checking the host, installing OpenShell, creating the agent and the environment, running a first session, confirming that the policy held, and changing `policy.yaml` for your own agent. Each step says what to run, what a healthy result looks like, and what to do when the result is not healthy. The steps are meant to be done in order, finishing one before starting the next.